Someone without a lawyer who faces a subpoena is pointed by Anthropic's claude-for-legal litigation-legal plugin to a professional regulator's referral service as the quickest route, whether a US state bar, the SRA or Bar Standards Board in England & Wales, or the Law Society in Scotland, Northern Ireland, Ireland, Canada or Australia. A non-lawyer lacking attorney review also gets a single page to bring along, setting out type, issuing authority, deadlines, scope, objections with strength, privilege and burden issues, proposed posture, what could go wrong and questions to ask. Claude prepares it under the subpoena-triage skill's instructions.